An embedded Zoom meeting gets a main container and an area for accessibility announcements without the developer writing either one. With Zoom Meeting SDK Web Client View, the full-page option, the SDK inserts both elements itself, and the Zoom plugin's `zoom-meeting-sdk-web-client-view` skill tells developers neither to build them by hand nor to take them out. The container's selector is `#zmmtg-root`, and announcements go to `#aria-notify-area`.